**Decision guide: does a corrected MCP tunnel install need new credentials?**

You have edited a wrong tunnel domain or tunnel ID for an MCP tunnel in Claude Enterprise and have not deployed it. Use these questions to choose the next step. The "correct tunnel's page" is the page in claude.ai for the tunnel that the install should use.

**Was only the domain wrong?** Go directly to deploying the correct value. No credential work is required.

**Otherwise, are all three statements true?**

- The install's connect token appears on the correct tunnel's page.
- The fingerprint of its certificate authority (CA) appears there and has not been revoked.
- Setup has never passed using a setup token from a different tunnel.

Three yes answers also send you straight to deployment. Any no means working through the credentials below.

**Connect token.** If it is already on the correct tunnel's page, leave it alone. If it is absent, ask an Owner for one from that tunnel. On an added Docker Compose host, hold off on storing a token until a later step of the correction calls for it.

**CA, when you supplied the CA or the server certificate.** An Owner looks for the CA on the page. A missing CA gets added by the Owner. A revoked CA must not be added: replace it, and use the old fingerprint when revoking the unused credentials.

**CA, when the setup component created it.** The correct tunnel needs a setup token from an Owner and room for the CA under the tunnel maximums. When **Certificates** already lists two other CAs that aren't revoked, revoke an unused certificate on that tunnel.